Graph, the developer productivity product from LaunchNotes, reduces incident identification time by up to 5x for site reliability engineering (SRE) teams, according to Anthropic's LaunchNotes case study. The result is reported for teams that use Graph with Claude in Amazon Bedrock. The case study's headline figure reads "5x faster incident identification for SRE teams," while its list of workflow impacts states the figure as "up to 5x."